Turning off Anthropic Human Review in a workspace makes it unusable for App Attest authentication with the beta Claude for Foundation Models Swift package. That deserves a check before registering an app, since the workspace chosen at registration can't be swapped afterward. The selected workspace is also the one charged for everything the app sends to Claude. This single, permanent link to a workspace is a property of each app integration created in the Claude Console.